The Connect error on a managed connector's page improved in Claude Desktop v6.28899.2 (2026-11-19) for third-party (3P) deployments. When someone clicked Connect and the organization's server answered with HTTP 403, the error could show the message from the response body if that body was a JSON-RPC error. Administrators could use the message to tell people whom to ask. Any other body produced the usual error.